A data analyst named Wen has just completed the guided demo in Anthropic's Agent SDK workshop (the `anthropics/agent-sdk-workshop` repository). She is about to assemble her own agent for the first time, and she would rather not learn an unfamiliar scenario and an unfamiliar way of working at the same moment.

The `00-warmup/` breakout is the place for her to start. Breakouts are the workshop exercises in which participants build an agent from pre-built tools and sub-agents, and `00-warmup/` is the one marked for people who are new to them. It uses the same briefing task as the guided demo, so Wen already knows the job and can feel the transition from watching a tour to choosing components herself. She edits `config.py` in `00-warmup/`, which holds the component picks and system prompt, then runs it with `./workshop breakout <name>`.